Plugin distribution in Claude Cowork works as a hand-off inside an organization. The person who built the plugin, a bundle of skills, brings it to whoever owns the organization's private marketplace, the admin-managed catalog of company-approved plugins. That owner does the publishing. The role varies by company: it might be a team lead, an enablement or operations owner, or IT.